**Connecting an unmanaged machine to a Claude apps gateway**

When a machine has no managed settings, the developer can set up sign-in to the organization's self-hosted Claude apps gateway personally, provided Claude Code is v2.1.295 or later. Afterward `/login` shows the **Cloud gateway** screen for the chosen address, and the TLS fingerprint prompt is still displayed on first connect. Project files don't work for this: both `.claude/settings.json` and `.claude/settings.local.json` are skipped for these keys. The place for `forceLoginMethod` and `forceLoginGatewayUrl` is the user settings file, `~/.claude/settings.json`:

```json
{
  "forceLoginMethod": "gateway",
  "forceLoginGatewayUrl": "https://claude-gateway.internal.example.com"
}
```